A school timetable startup has its GitHub Actions workflow fetching a signed identity token already. What remains is telling Anthropic to accept that token, and the founder would like to click through a guided flow rather than write requests by hand.

The Claude Console has a wizard for Workload Identity Federation (WIF), the feature that exchanges GitHub's token for a short-lived Anthropic access token:

1. Go to the Workload identity page at `platform.claude.com/keys/workload-identity`.
2. Click **Connect workload**.
3. Select the **GitHub Actions** tile.

The wizard then guides him through three tasks and creates the resources: registering the federation issuer (GitHub's `https://token.actions.githubusercontent.com`), creating a service account, and creating the federation rule that determines which workflow runs can authenticate. If he later prefers an API, the issuer and rule values are the same whether typed into the wizard or sent to the Admin API.